**The hosted service and your server, side by side**

In Claude Managed Agents, "the service" means three things together: the API, the agent loop, and the storage for agents, sessions, and session history. It is one of two parts that a customer can host. The other part is the sandboxes, the containers, VMs, or similar isolated workspaces where an agent's tools run commands and work on files. When Anthropic runs the service, it is called the hosted service. When you run it under self-hosted Managed Agents, with its own database, it is your server.

**What is shared.** The two expose the same API. The SDK and the `ant` CLI therefore work against your server, and the general Managed Agents documentation applies to it.

**What is missing.** Certain features are available only on the hosted service. Read the list of differences before you commit to self-hosting.

**Where things sit.** Your applications, the server, its database, and your workers (the programs that run the agent's tools) all run inside your network.

**Where model calls go.** The server sends each one to the inference provider that you configure. The Claude API is the default. The alternatives are Amazon Bedrock, Claude Models on Google Cloud (Google managed), Microsoft Foundry, and your own model gateway.

**How it is reached.** Code and scripts use the SDK or the `ant` CLI. For people, the server's address hosts a console webpage, where they sign in through your identity provider, create agents, and run sessions.